**`@claude review stop` in Code Review**

`@claude review stop` ends an `@claude review always` subscription on a pull request, and it does so without starting a new review. It was added to Code Review in Claude Code 2.1.307 on October 21, 2026. The words `off` and `pause` are accepted in place of `stop`, which gives three forms:

```
@claude review stop
@claude review off
@claude review pause
```